Dana is testing several ways to keep a long-running agent's context small, and she wants fair trials. If every trial can save notes to outside storage, she cannot tell which technique produced a result.

The Python example in the Claude Cookbook on context engineering (March 20, 2026) shows a pattern she can copy. The memory tool of the Claude API, which persists notes across sessions, is defined once but joins the tool list only when a `memory_handler` is passed to the agent loop, `run_research_session`:

```python
MEMORY_TOOL_SPEC = {"type": "memory_20250818", "name": "memory"}

# inside run_research_session, where memory_handler defaults to None
tools = list(BASE_TOOLS)
if memory_handler is not None:
    tools.append(MEMORY_TOOL_SPEC)
```

`BASE_TOOLS` holds the agent's three custom tools. The baseline run, the tool-result clearing run and the compaction run do not get the memory tool. The memory tool itself requires no beta header.